**Why `.anthropic-memory-store` must stay untouched**

The file `.anthropic-memory-store` marks a directory as a memory store's working copy in a self-hosted Claude Managed Agents sandbox. Each store directory under `/mnt/memory/` holds one. `EnvironmentWorker`, the Python, TypeScript or Go SDK worker that downloads and syncs stores, depends on it: if the marker is missing or has been altered, the worker won't sync that directory. Leave the file in place and leave its contents unchanged.